**The two keys inside `precondition`**

`precondition`, an argument of the memory update call for Claude Managed Agents memory stores (beta), is an object with two keys. `type` holds the string `"content_sha256"`, and `content_sha256` holds the hash taken from the memory object. In the Python SDK, with `mem` as that object and `store` as its store:

```python
client.beta.memory_stores.memories.update(
    memory_id=mem.id,
    memory_store_id=store.id,
    content="CORRECTED: Always use 2-space indentation.",
    precondition={"type": "content_sha256", "content_sha256": mem.content_sha256},
)
```

The new `content` is applied only if the stored hash still matches.